**Briefing: the Klue plugin in the Claude marketplace**

Klue is the name of a plugin listed in the Claude marketplace on claude.com, at the address claude.com/marketplace/plugins/klue. The same name belongs to its maker, since the listing credits the plugin as "Made by Klue". The listing also carries the mark "Anthropic verified". Two parties are therefore named on the page in different roles: Klue as the maker, and Anthropic in the verification label.

The purpose of the plugin is competitive research for Klue. Its listing describes it in one sentence: "Competitive research for Klue: grounded seller guidance on competitors, positioning, objections, win/loss, buyer feedback, and deals, with a connection to Klue's MCP."

That description can be read in three parts.

First, it says what the plugin gives and to whom. The output is guidance for sellers, and the listing calls that guidance "grounded".

Second, it names the subjects that the guidance covers. There are six of them:

1. competitors
2. positioning
3. objections
4. win/loss
5. buyer feedback
6. deals

Third, it names a connection. The Klue plugin comes with a connection to Klue's MCP, which means that the listing presents seller guidance and that link to Klue's MCP together in a single plugin.